The Anthropic managed offering of Claude Models on Google Cloud matches the Claude API in multilingual coverage. Both the Messages API and Managed Agents are listed as Available there, for all models. Multilingual support is Claude's ability to understand and write many languages, for instance Brazilian Portuguese or Arabic. The "(Anthropic managed)" label matters, because the Google managed offering lists only the Messages API for this feature.